At a company offering an IT automation copilot, a reviewer finds that one flagged message among several was abusive, another was harmless, and the rest went unjudged individually. The developer wants to report that detail.

Enterprise Frontier Safeguards (beta) on Claude Platform allows it through `verdicts`, an optional list in the response file that answers a Safety Case (Anthropic's request to investigate a set of messages). Each entry judges one message with an `item_id` and a `determination`. An entry marked `violation` may add a `policy_category`:

```json
{
  "item_id": "msg_01XFDUDYJgAACzvnptvVoYEL",
  "determination": "violation",
  "policy_category": "cyber"
}
```

The list doesn't have to cover every message. Every `item_id` must belong to the Safety Case and appear only once. `verdicts` can never be `null`, so a serializer that emits `null` for unset values should omit the key.